Following a teammate's notes, a developer on a podcast-discovery app opens the workspace's Data retention page in the Claude Console, looking for the option that sends conversation records and case files to the company's own S3 bucket. The option isn't there.

The setting in question is **Safety Case and Transcript storage**. It belongs to customer-owned storage under Enterprise Frontier Safeguards (EFS, in beta) on Claude Platform, and it directs a workspace's Transcripts and Safety Cases to a bucket in your own cloud account.

First make sure that the **Enterprise Frontier Safeguards** card is selected on that page. If the card is selected and the setting still doesn't show, contact your Anthropic account team. Where the page does show the setting, choose the same bucket there as under **Sealed Safety Data storage**.